A range of 5k-10k tokens is the aggressive starting point suggested for workflows whose items are clearly separated, such as a queue of support tickets. The number is the threshold at which history gets replaced by a summary in SDK-based context compaction, configured through the `compaction_control` parameter of the Claude Agent Python SDK. Claude Cookbook guidance from November 24, 2025 ties this low setting to having clear per-item boundaries and advises tuning it afterward. On Opus 4.6, that guidance favors server-side compaction, which requires no SDK-level setup.